**Thinking that's served from the prompt cache never shows up in a response again, so I assume it isn't counted. Correct?**

No. On the Claude API, cached thinking blocks count as input tokens when they're read from the prompt cache, even though you don't see them again. Visibility has no bearing on the count: a kept thinking block counts at the length of the full thinking, even when its `thinking` text is empty. On a model that keeps thinking from all earlier turns by default, such as Claude Fable 5.2 or Claude Opus 4.7, include those cached blocks when you estimate input tokens for later requests.